Prior review history, goal tracking data, employee details and current role information can be brought into a performance review from a company's HR system. The condition is a connected human resources information system, written as the placeholder `~~HRIS`. With that connection in place, the `performance-review` skill of Anthropic's human-resources plugin directs Claude to retrieve the history and goal data and to fill in the employee and role details ahead of time.